**Q: In Zoom Phone, seeing which firmwares can be updated is a different scope from the firmware update rule ones, isn't it?**

It is. "List updatable firmwares" sits in the Firmware Update Rules group of the Zoom plugin's granular OAuth scopes reference (anthropics/knowledge-work-plugins), but its scope names a different resource, `list_firmwares`. The endpoint requires one of these:

```
phone:read:list_firmwares:admin
phone:read:list_firmwares:master
```

The rule endpoints use other names: `phone:read:list_firmware_update_rules` lists the rules and `phone:read:firmware_update_rule` gets one rule's information, each with `:admin` or `:master`. Neither of those is listed for "List updatable firmwares", so an app that shows both rules and updatable firmwares requests the firmware list scope in addition.